A game studio has a nightly script that files a ticket against any internal plugin whose current version lacks a description or release notes. One night it files tickets against the whole inventory, including plugins whose authors wrote careful notes.

The script reads the Plugins API of the studio's Claude Enterprise organization, which uses a customer-managed encryption key (a key that the studio controls). The bug is the assumption that `null` means the author declared nothing. While the key is unavailable, `display_name`, `description`, `manifest_version`, `release_notes`, and `components` can be `null` on every plugin and version in a response, whether or not a value exists.

To fix it, the script should stop treating `null` in those five fields as evidence of missing metadata during a key outage. When they are empty across the whole response, it can skip ticket filing and run again after the key is restored.